**Briefing: what the dcf-model skill needs and what it builds**

Anthropic's anthropics/financial-services repository includes dcf-model, a skill that directs Claude to build discounted cash flow (DCF) models for equity valuation in Excel. The repository states that its agents draft analyst work product for review by a qualified professional and do not make investment recommendations.

**Required from the user.** Two inputs are the minimum: a company identifier, either a ticker symbol or a company name, and revenue growth rates for the projection period. A user without growth figures can say "use consensus".

**Optional.** The projection period defaults to 5 years, and the terminal growth rate defaults to 2.5-3.0%. The user may also supply Bear/Base/Bull scenario cases with growth and margin assumptions, plus specific inputs for the weighted average cost of capital (WACC) if the capital asset pricing model (CAPM) is not being used.

**The workbook.** Claude is told to create two sheets. DCF holds the main valuation model, and WACC holds the cost of capital calculation. Sensitivity tables belong at the bottom of the DCF sheet, not on a sheet of their own, which keeps all valuation outputs together.

**The quality bar.** The skill's rubric asks every model to maximize six things:

1. Realistic revenue and margin assumptions based on historical performance
2. Appropriate cost of capital calculation with proper CAPM methodology
3. Comprehensive sensitivity analysis showing valuation ranges
4. Clear terminal value calculation with supporting rationale
5. Professional model structure enabling scenario analysis
6. Transparent documentation of all key assumptions